"Ask Claude", the App Intent in Claude for iOS for messaging Claude without opening the app, can be used on its own in several ways on iOS 18 and above. A user can select text and send it directly to Claude through the Share menu. A user can ask Siri to "Ask Claude", after which Siri prompts for a message. Typing "Ask Claude" in Spotlight search also sends a query quickly. Each message counts toward the user's overall usage limit.